**My Claude Code settings have `"tui": "fullscreen"`. Can I flip the renderer for a single run without editing the file, and what wins if two env vars disagree?**

Two environment variables outrank the `tui` key for one session. Setting `CLAUDE_CODE_NO_FLICKER=1` enables fullscreen, the flicker-free alt-screen renderer. Either `CLAUDE_CODE_NO_FLICKER=0` or `CLAUDE_CODE_DISABLE_ALTERNATE_SCREEN=1` disables it, so use one of those two to override your saved `"fullscreen"` value for that session.

On conflicts, off wins. When both variables are set, for example `CLAUDE_CODE_NO_FLICKER=1` together with `CLAUDE_CODE_DISABLE_ALTERNATE_SCREEN=1`, Claude Code leaves the fullscreen renderer off. If `CLAUDE_CODE_NO_FLICKER=1` seems to do nothing, check whether the other variable is also present in your environment.